**How do I edit one Claude model setting on Agent Platform without clobbering the rest? I'm juggling logging and data sharing for Claude Opus 5.6.**

Use the `updateMask` field of the `setPublisherModelConfig` request. On Claude Models on Google Cloud (Google managed), logging and data sharing are separate settings, and the value depends on which one you're changing:

- **Turning on data sharing:** set `updateMask` to `dataSharingEnabledProvider`. Without the field, the request replaces the model's other settings, such as logging.
- **Changing logging:** set `updateMask` to `loggingConfig`, which keeps data sharing on.

The second case matters because Claude Opus 5.6 returns a 403 error without data sharing, unless the project is approved for zero data retention. Data sharing gives Anthropic access to your prompts to that model and its responses.